**How workspace rate limits are grouped in a response**

Each rate-limit group gets one object when the Claude API lists a workspace's limits. Which groups qualify depends on the request: those with one or more overrides normally, or all visible groups that have organization-level limits when `include_inherited` is `true`. The object has six fields, namely `workspace_id`, `rate_limit_id`, `models`, `limits`, `group` and a `type` fixed at `workspace_rate_limit`. It is called a WorkspaceRateLimit, and List Workspace Rate Limits delivers these objects in the `data` array of its response.